**We never enabled dynamic workflows on our self-hosted Claude Managed Agents server, so I can leave them out of the security review. True?**

Not true, because workflows are on by default in self-hosted Managed Agents. Having done nothing to enable them doesn't mean they are off.

They deserve a place in the review because of where the code executes. With dynamic workflows, agents write scripts, and those scripts run in your server's own process, outside any sandbox. This differs from the agent's shell and file tools, which workers run in your sandboxes and which the server (`cma-server`) never runs. The containers or VMs around your workers therefore don't enclose workflow scripts. Review how workflows run on your server as part of securing the deployment.